**Why AI answers come back generic, and the fix**

Generic answers from an AI tend to appear when it has been told nothing about the work behind the question. The remedy is to supply your research, your methods and your goals, and to make that information carry over from one session to the next. Claude Academy's beta course AI Fluency for Scientists teaches both steps in the part titled "Give AI the context and goals it needs."